**`CMA_MAIL__PASSWORD`: the environment variable that pairs with `mail.username`**

`CMA_MAIL__PASSWORD` carries the mail password for a self-hosted Claude Managed Agents server, and it must be set together with the `mail.username` setting. Each mismatch has its own message in the server log:

| Message | Fix |
| --- | --- |
| `the CMA_MAIL__PASSWORD environment variable is set and mail.username is not` | Add `mail.username`, or drop the variable. |
| `mail.username is set and the mail password is not` | Add `CMA_MAIL__PASSWORD`, or drop `mail.username`. |

Restart the server after either fix.